**`null` for `async_tools` gives a 400**

*My request builder writes `null` for every option that's unset. Claude Managed Agents session creation now fails with a 400 on `async_tools`. Isn't `null` the same as leaving it out?*

Not for this field. `async_tools` controls whether the agent can keep working while tool calls run, and the API treats the two cases differently:

| What you send at creation | Outcome |
|---|---|
| Field omitted | Same as `{"type": "disabled"}` |
| `null` | 400 error |

Change your builder so that it drops the `async_tools` key entirely when the option is unset. The session is then created with async tools disabled, and the agent does nothing else until its tool calls have results.